**Q: My HTTP MCP server rejected Claude Code's credentials on first connect and there was no retry. A colleague's server did get retried after an auth error. Why the difference?**

Claude Code retries an HTTP or SSE Model Context Protocol (MCP) server's first connection up to three times on transient errors. Authentication and not-found errors normally aren't retried, because resolving them takes a configuration change.

Your colleague's server probably uses a `headersHelper`. When that helper is the server's only source of the `Authorization` header, Claude Code retries an authentication error anyway: it re-runs the helper on every attempt, so a later attempt can pick up a fresh credential. The exception covers authentication errors only. Without that setup, fix the configuration first.